After adding Zoom meetings to a fitness coaching app, an Android developer named Tobias finds the install file far bigger than before. He wants to know which change to try first.

The SDK Size Optimization guide in the Zoom plugin (Anthropic's `knowledge-work-plugins` repository) names ABI filtering as the primary method Zoom recommends for reducing APK size. ABI filtering limits the APK, the Android install package, to only the CPU architectures the app needs. The setting goes in the app module's `build.gradle`:

```gradle
android {
    defaultConfig {
        ndk {
            abiFilters 'arm64-v8a'
        }
    }
}
```

That version targets modern devices only. For broader device support, Tobias would replace the filter line with one that names both architectures:

```gradle
abiFilters 'arm64-v8a', 'armeabi-v7a'
```

The second form produces a larger APK, about 97 MB against about 71 MB in the Zoom Developer Forum figures that the guide cites.